# Design note: when Claude Desktop on Linux contacts `downloads.claude.ai`

Claude Desktop on third-party (3P) comes in two Linux packages. The standard one downloads the VM workspace bundle and the Claude CLI binary from `downloads.claude.ai`, while the offline one, for Ubuntu 22.04 or later, includes both. The three situations below involve repairs and package switches, and in each one a device can reach for that host.

**A damaged file.** If `disableAutoUpdates` isn't set, an offline install that finds a damaged file tries `downloads.claude.ai` for a replacement first. Where the host is blocked, the user sees a download error, and the fix is to reinstall the package, just as it is when the setting is `true`.

**A leftover repository.** Moving from standard to offline means installing an offline version no older than the installed one. Anthropic's apt repository must then be removed, or `apt` continues to call the host:

```bash
sudo rm -f /etc/apt/sources.list.d/claude-desktop.list /etc/apt/sources.list.d/claude-desktop.sources /etc/apt/sources.list.d/claude-desktop-updates.sources
```

**A return to the standard package.** This direction brings the dependency back, because the app resumes downloading its components from the host. The administrator drops the apt source for their own repository if the device has one, adds Anthropic's repository so that `apt` checks the signature, and runs the following, accepting a downgrade if `apt` lists one:

```bash
sudo apt update && sudo apt install claude-desktop/stable
```

The internal mirror matters too. Tasks in the standard package on Ubuntu 24.04 or later require `virtiofsd` from the mirror's `universe` component.